A knitter sells the same beanie in rust, navy and cream on a single Etsy listing. She has a picture of each, and she wants a shopper who picks navy to see the navy hat.

In the Bulk Photo & Video Upload for Etsy plugin, listed in the Claude marketplace, the skill for this is `photos-for-options`. It links listing photos to Etsy options such as colours or styles, so buyers see the right picture when they choose. The skill is meant for when a seller wants variation photos or a photo for each colour. For the knitter, that means linking the rust photo to the rust option, the navy photo to navy and the cream photo to cream. Options that differ by style can be linked to photos with the same skill.